**Checklist: reviewing a Sign in with Claude request**

Sign in with Claude, in beta, lets a third-party app accept your Claude account as a login. An approval page appears before anything is shared, and it appears each time you sign in.

**Verify the app**
- Read the app's name and web address. Anthropic doesn't manage these apps.
- Remember that the app's own terms and privacy policy apply to whatever you share.
- Click "Decline" if you don't recognize or trust the app.

**Read the request**
- Identity means an ID given only to this app, plus when and how you last logged in to Claude.
- Email means your address and its verified status.
- Name means the full name on your Claude account.
- "Let (app) keep this access without you signing in again" is ongoing access: the app can look up your current name and email address later, until you unlink it or the access expires.

**Know what stays out**
- Approval leaves your chats, projects, files and memory unshared.
- Your Google password, login link and other credentials for logging in to Claude are never seen by the app.
- Connecting the app to Claude is another matter: once it is connected, Claude can send the app information from your chats.

**Withdraw access you already granted**

If an approved app shows in your list of external apps, unlink it. Open Settings > Account (in the Claude Console, Settings > Profile) and locate "External apps you signed in to with Claude." From the menu next to the app, choose "Unlink," then confirm with "Unlink." The app can no longer check your Claude details. Unlinking doesn't log you out of the app or delete the account and data it holds.